Hana, an engineer at a logistics firm, has her Claude tools stored as nested dictionaries full of braces, types and required lists. She wants to find tools by meaning and wonders what exactly to hand to a text model. The Claude Cookbook recipe "Tool search with embeddings" answers with a two-step process in Python, because tool definitions are structured JSON objects with names, descriptions and parameters.

First, each tool is converted into a human-readable text representation. The recipe's helper `tool_to_text` writes a `Tool:` line, a `Description:` line and, when parameters exist, a `Parameters:` line. Second, that text is turned into embedding vectors (numeric representations of meaning) with SentenceTransformer's `all-MiniLM-L6-v2` model:

```python
from sentence_transformers import SentenceTransformer

embedding_model = SentenceTransformer("sentence-transformers/all-MiniLM-L6-v2")
tool_texts = [tool_to_text(tool) for tool in TOOL_LIBRARY]
tool_embeddings = embedding_model.encode(tool_texts, convert_to_numpy=True)
```

Here `TOOL_LIBRARY` is the list of tool definitions, so Hana substitutes her own.